Ines takes over a customer success team and inherits its Slack channel. Claude answers some untagged questions and skips others, and she can't tell whether her predecessor changed a setting or gave Claude special directions. She has been posting test messages to work it out.

Claude Tag offers two direct checks. To confirm the channel's reply setting, she opens the channel's Configure page from the **Configure** link in the footer of any Claude reply and looks at **How Claude participates**. If it shows the default, **Respond automatically**, Claude may reply to untagged messages that it judges warrant a reply.

To confirm an instruction Claude saved, she asks it in the channel:

```text
@Claude what do you remember about responding in this channel?
```

The Configure page covers the setting, and the question covers saved instructions, so Ines needs both checks.